**4,194,304 bytes: the size budget for mid-conversation tools**

A conversation can stay far below 10,000 tools and still be rejected when schemas and descriptions are long. On the Claude Messages API with the `inline-tools-2026-09-15` beta header, 4 MB (4,194,304 bytes) caps two separate measurements: the rendered tool text, and the combined size of definitions sent after the first user message. The second total includes only definitions that remain available, checked after any message. Going over either cap produces a 400 error with `error.details.error_code` set to `available_tools_limit_exceeded`.